A museum uses the Claude API for a visitor Q&A kiosk and for cataloguing scanned archive letters, each in its own workspace. Whenever the archivists start a big run, kiosk requests begin to fail. The IT lead's fix so far is a sticky note asking archivists to wait until closing time.

An organization on the Claude API can set spend limits and rate limits for each workspace, which protects its workspaces from overuse. Giving the archive workspace lower limits holds down its monthly cost and its request rate. These settings only restrict: a workspace limit can't raise the organization's limits.

Availability depends on the platform:

* On Claude Models on Google Cloud (Anthropic managed) and on Claude Platform on AWS, the default workspace can't have spend limits.
* On Claude Platform on AWS, per-workspace rate limit configuration is not available.